**Needs certificate** is a status on an MCP tunnel's page in claude.ai for Claude Enterprise. For as long as the page shows it, Claude sends that tunnel no requests. This makes the certificate the third point to check when adding a connector fails or no tools appear, after the tunnel client's connection and the tunnel's organization. An Owner or Primary Owner can see the status by opening the tunnel from **Organization settings > Tunnels**.